`Base64PDFSourceParam` expects text, not raw bytes: its `Data` field takes the PDF as a base64 string. A Go program using the Anthropic Go SDK produces that string with `base64.StdEncoding.EncodeToString` and then hands the source struct to `anthropic.NewDocumentBlock`, which builds the document block for a Claude API message.

```go
b64 := base64.StdEncoding.EncodeToString(pdfBytes)
doc := anthropic.NewDocumentBlock(anthropic.Base64PDFSourceParam{Data: b64})
```

The variable `pdfBytes` holds the file's contents before encoding.